Among the Response Tone Guidelines of `review-issue`, the issue-review command in Anthropic's claude-cookbooks repository, one covers cookbook proposals (issues suggesting new content or significant additions) that are being turned down. Claude is told to "be direct but not dismissive when declining proposals." A separate guideline in the same list asks it to "provide actionable next steps when possible."